**`webinar-invite` and `webinar-depromote`**

`webinar-invite` and `webinar-depromote` are webinar-specific events in the Zoom Meeting Web SDK that report role changes. Zoom webinars have three roles: host, panelist and attendee. According to the Meeting SDK webinars reference in the partner-built Zoom plugin (anthropics/knowledge-work-plugins), `webinar-invite` fires when an attendee is invited to become a panelist, and `webinar-depromote` fires on demotion from panelist to attendee.

```javascript
client.on('webinar-invite', (payload) => {
  // Attendee invited to become panelist
});

client.on('webinar-depromote', (payload) => {
  // Demoted from panelist to attendee
});
```